**Matching a Go SDK release to a Claude model**

Working backward through `anthropic-sdk-go` releases shows when several models appeared. Release 1.31.0 of 2026-04-07 brought `claude-mythos-preview`. Release 1.23.0 of 2026-02-17 delivered `claude-sonnet-4-6`, and release 1.13.0 of 2025-09-29 covered Claude Sonnet 4.5. Upgrading the Anthropic Go SDK to 1.7.0 (2025-08-05) dropped older deprecated models, and that same upgrade introduced `claude-opus-4-1-20250805`.